**Q: What goes in cURL's `--aws-sigv4` option for Claude in Amazon Bedrock, and which headers come along with it?**

For `us-east-1`, the value is `aws:amz:us-east-1:bedrock-mantle`. Supply the access key and secret with `-u`, then send three headers: `x-amz-security-token` with your session token, `content-type`, and `anthropic-version: 2026-10-21`. The JSON body carries `model`, `max_tokens` and `messages`. This request goes to the Messages API on the `bedrock-mantle` endpoint with the model `anthropic.claude-opus-5-5`:

```bash
curl https://bedrock-mantle.us-east-1.api.aws/anthropic/v1/messages \
  --aws-sigv4 "aws:amz:us-east-1:bedrock-mantle" \
  -u "$AWS_ACCESS_KEY_ID:$AWS_SECRET_ACCESS_KEY" \
  -H "x-amz-security-token: $AWS_SESSION_TOKEN" \
  -H "content-type: application/json" \
  -H "anthropic-version: 2026-10-21" \
  -d '{
    "model": "anthropic.claude-opus-5-5",
    "max_tokens": 1024,
    "messages": [
      {"role": "user", "content": "Name three rivers in Europe."}
    ]
  }'
```